# Design note: what Anthropic receives from a Directory submission, and what the submitter does not

This note maps the permissions created when a developer submits Software (an MCP server, Skill folder, plugin, app, or other software, container, or data) to an Anthropic Directory, meaning any Anthropic directory, repository, surface, or similar offering. The Anthropic Software Directory Terms define them.

| Permission given to Anthropic | What it covers | Purpose |
|---|---|---|
| License to reproduce, display, and distribute | Descriptions of the Software and its documentation, whether the submitter provides them or they are made available through the Software | Presenting the Software in the Directories |
| License to display in Directories | The submitter's name, trademarks, logos, and other branding materials associated with the Software | Identifying and promoting the Software, the Directories, and the Anthropic Services to users and the public |
| Authorization | Reviewing and testing the Software, and collecting and using functional metadata about it | The metadata is used to improve the Anthropic Services and may be shared with Anthropic's users |

Both licenses are non-exclusive, royalty-free, and worldwide. The first one reaches beyond the text that a developer hands over, since descriptions and documentation made available through the Software fall under it too.

The branding permission has no counterpart in the other direction. Anthropic may show the developer's logo in a Directory, but inclusion gives the developer no rights to use Anthropic's name, trademarks, or intellectual property. A listing also creates no partnership, employment, or agency relationship between the developer and Anthropic.